A newsroom's fact-checking agent is moving to Claude Sonnet 5.6. It reads dozens of sources per story, keeps notes in files and has old lookups removed automatically. The editor-engineer asks whether anything about the note-taking needs retesting.

It does. The agent pairs the memory tool with context editing (beta header `context-management-2025-06-27`), and two prompts normally push Claude to save information. The memory tool tells Claude to save its progress as it works. In addition, the API warns Claude to save important information as the context nears the clearing threshold.

On Claude Sonnet 5.6 and Claude Opus 5.6, the API doesn't send that warning. The team should run long stories and test whether Claude saves what it needs in time. If Claude loses something from one tool's results, listing that tool in `exclude_tools` keeps its results from being cleared, although they continue to take up context.